# Design note: what a mod's hooks gained in Claude Code 2.1.290

A mod extends Claude Code by registering plugin hooks, which are handlers for named events such as `tool.check` and `turn.step`. The release of October 5, 2026, version 2.1.290, gave mod authors more information at both events and a way to audit what they registered.

## Permission checks

Two fields arrived for `tool.check`:

- `agentId` was added to the event, so a hook can tell a subagent's permission check from one made by the main session. A mod that should be stricter with subagents now has a field to branch on.
- `ceiling` was added to the question and the verdict that the hook reads. It names the approval that an organization requires for a tool.

## Server-side tool calls

Some tool calls are run by the API itself, namely the advisor. The release added `serverToolUses` to the result of a mod's `turn.step` hook to list them. Each entry has the call's id, name, input, start and end, so a mod can record which of these calls happened and when.

## Auditing the gating hooks

The `claude plugin validate` command began listing each hook that a mod registers at a gating site, together with whether that hook has a `.catch`. For scripts, the same list appears as `gatingHooks` in the JSON output:

```bash
claude plugin validate --json
```

A team that wants every gating hook to carry a `.catch` can read `gatingHooks` from this output before it ships a mod.